View-only access is what a reader gets when opening one of Anthropic's Claude Docs from a shared link. To hand out such a link, the person sharing starts in the open doc, clicks the Share button, and then picks the option named "Anyone with the link". Anthropic described this procedure for Claude Docs in a Claude changelog entry dated Dec 14, 2026.